"It says created, so why hasn't it condensed anything?" asks a developer building a podcast show-notes tool. He wrote this file and ran `ant apply agents/show-notes.md` with version 1.30.0 or later of the `ant` CLI:

```markdown
---
name: Show notes
model: claude-opus-5-6
---

You turn podcast transcripts into short show notes.
```

The command did its job. `ant apply` creates and updates Claude API resources from files: here it read the frontmatter as the agent's configuration and the body as its system prompt, created the agent, and recorded the new ID in the lockfile `claude-lock.json`.

Putting that agent to work is the next step. In Claude Managed Agents, a developer runs an applied agent by starting a session. He should also commit `claude-lock.json`, so that a later `ant apply` updates this same agent instead of creating another one.